**We've had zero data retention on the Claude API for a long time, so I assumed every model runs under it. Is that wrong?**

For Covered Models, which require 30-day retention unless you qualify for zero retention, that assumption doesn't hold. Under legacy zero data retention (Legacy ZDR), the rule depends on the model. Claude Fable 5.2, 5.1 and 5 and Claude Mythos 5.2, 5.1 and 5 are not available under Legacy ZDR unless Anthropic expressly authorizes it. Claude Opus 5.6 works on eligibility: not every Legacy ZDR organization can use it under that arrangement, so check whether yours is eligible. Enabling 30-day retention for a workspace is another way to meet these models' requirement.